The same screen-driving agent, which updates room listings in a coworking company's booking software, behaves differently depending on where it is deployed. With Claude Fable 5.2 on Amazon Bedrock the request goes through, while elsewhere it stops with:

```
does not support tool types: computer_20251124
```

This 400 depends on both model and platform. Claude Fable 5.2 and Claude Mythos 5.2 return it everywhere except Amazon Bedrock. Claude Opus 5.6 and Claude Sonnet 5.6 return it as well. Claude Opus 5.5 returns it on the Claude API.

Where the error appears, the request is declaring the `computer_20251124` tool to a model that does not support that tool type. The developer swaps in `{type: "computer_toolset_20260801"}`, sent with no beta header, no `name` and no display size, and updates the agent loop to handle member tool calls.